**A variance commentary request to Claude: three parts**

An effective request for variance commentary tells Claude three things.

- **Audience and form:** for example, March commentary for cost center 410, as a doc the controller will review and edit.
- **Sources to use and cite:** build from the budget-vs-actuals export, in the commentary template's order, explain every variance over 10% or $10,000, and cite the export row for each figure.
- **Assumptions and gaps:** mark anything the data doesn't explain, or the budget owner hasn't confirmed, "To confirm" instead of filling it in, and list assumptions at the end.

Change the month, cost center, and threshold to match yours.